`claude_code.at_mention`, an OpenTelemetry logging event in Claude Code, was capped in version 2.1.293: each time a prompt is read, it emits at most 100 agent events and 100 MCP-resource events. The same release changed the orchestrator of the self-hosted runner to sleep 4 to 6 seconds between polls instead of a constant 5, so that several replicas for one environment stop polling at the same moment.